**Our Code sessions get `code` settings from a Claude apps gateway. Does Claude Desktop's own policy get dropped, the way it does with a local managed settings file?**

Not by default. In a Claude Desktop on third-party (3P) Code session that receives a Claude apps gateway's `code` settings, those settings are the administrator policy, and `parentSettingsBehavior` defaults to `"merge"`. That key decides whether Claude Desktop's policy values apply beside the administrator policy. Don't depend on the default; write the value into the gateway's `code` settings. Use `"merge"` to keep Claude Desktop's policy values or `"first-wins"` to drop them. If you want them kept, set `"merge"` in each device's Claude Code managed settings as well, since a session that starts without the gateway's `code` settings follows the device's settings.